Excel has gone unresponsive in the middle of a request, and Aisha, an accounts clerk, is tempted to click around to wake it up. Claude for M365 shows that it is still waiting on a step.

The right response is to wait and avoid clicking repeatedly. Claude sends each step to Office and waits for Office to finish, and while Office is busy other actions can stall too.

If Claude then reports a timeout, that ends only Claude's wait. The step can still be running inside Office. Aisha should hold off until Office responds, save her workbook, and then ask Claude for a smaller step, such as one sheet or one range rather than the whole file.